# How to fetch a Claude Tag Bundle's allowed and blocked hosts with curl

These steps call List Bundle Domains, a beta organization endpoint of the Claude API for Claude Tag, from a shell.

**1. Set the Bundle's identifier.** The endpoint's path, `/v1/organizations/claude_tag/bundles/{bundle_id}/domains`, needs the ID of the Bundle whose hosts you want. That ID is a string with the prefix `capp_`.

```bash
BUNDLE_ID=capp_011CZkZjLP1cWxj5EtMmdgbq
```

**2. Put your API key in `ANTHROPIC_API_KEY`.** The call below sends it as a Bearer token in the `Authorization` header.

**3. Send the request.** The method is `GET` and the host is `https://api.anthropic.com`.

```bash
curl https://api.anthropic.com/v1/organizations/claude_tag/bundles/$BUNDLE_ID/domains \
    -H 'anthropic-version: 2026-10-21' \
    -H 'anthropic-beta: experimental-claude-tag-2026-10-21' \
    -H "Authorization: Bearer $ANTHROPIC_API_KEY"
```

Both `anthropic-` headers are optional for this endpoint. `anthropic-version` takes a string, and `anthropic-beta` takes an array of AnthropicBeta values. The values used here, `2026-10-21` and `experimental-claude-tag-2026-10-21`, are the ones in Anthropic's own example for the endpoint.

**4. Choose a page size if 20 is not what you want.** With no `limit` query parameter, each page holds up to 20 items. Any value from 1 to 100 is accepted. Quote the URL once it contains a query string:

```bash
curl "https://api.anthropic.com/v1/organizations/claude_tag/bundles/$BUNDLE_ID/domains?limit=50" \
    -H 'anthropic-version: 2026-10-21' \
    -H 'anthropic-beta: experimental-claude-tag-2026-10-21' \
    -H "Authorization: Bearer $ANTHROPIC_API_KEY"
```